The string `"claude_project_deleted"` is how Anthropic's Compliance API confirms that a Claude project has been deleted. It is a constant, so it reads the same whichever project was removed, and it doubles as the default. It arrives in the `type` field of the response to `DELETE /v1/compliance/apps/projects/{project_id}`, the Delete project endpoint. That field is optional in the response.